**Putting off testing because it seems like a big project**

Priya maintains an agent on the Claude API that sorts grant applications for a small foundation. She wants to reduce its cost but keeps postponing, assuming she first needs hundreds of labeled cases and a testing framework.

She can begin with far less. According to the Claude Cookbook guide "Cost Optimization on the Claude API" (August 9, 2026), the eval, a test set used to score the agent, does not need to be elaborate: a few representative tasks with known-good answers are enough to catch regressions. The guide's own example uses ten insurance claims, each with a human-labeled correct verdict of APPROVE, DENY, FRAUD or SUPERVISOR. Priya can pick a handful of typical past applications, write down the correct outcome for each, and record pass rate and cost per task on that set before and after every change she makes.